**Q: I printed `response.content` from the Anthropic Python SDK expecting a string and got a list. How do I pull out Claude's reply?**

A Claude Messages API response holds content blocks, each with a `type`, so search for the text block and read its `.text`. Anthropic's customer support agent guide takes the first block whose `type` is `"text"`, using `next()` with `None` as the default:

```python
text_block = next(
    (block for block in response.content if block.type == "text"), None
)
if text_block is None:
    raise Exception("An error occurred: Unexpected response type")
response_text = text_block.text
```

Handle the empty case too. The guide's chatbot raises an "Unexpected response type" exception when no text block is found, and it does so for ordinary replies as well as for the follow-up response after a tool call.